An executive session held during a board meeting calls for its own separate note, and a disclosed conflict of interest calls for noting a director's recusal where that applies. The reviewer of draft minutes is asked about both before the minutes are circulated. Each question is an item on the review checklist that follows the draft in the board-minutes skill, one of the skills in Anthropic's corporate-legal plugin in the anthropics/claude-for-legal repository.